# Worked example: one Canopy endpoint through riv2025-long-horizon-coding-agent-demo

Canopy is the demo app built by the autonomous agent in anthropics/riv2025-long-horizon-coding-agent-demo, an archived repository from AWS re:Invent 2025. This example places one expected endpoint, `POST /projects/{id}/issues`, in the CDK-first flow that ONBOARDING.md describes.

The endpoint comes from the build plan, `prompts/canopy/BUILD_PLAN.md`, the full specification that the agent reads and implements. The plan's expected endpoints cover projects, issues, sprints and comments, and others include `POST /projects`, `PATCH /sprints/{id}` and `POST /issues/{id}/comments`. Canopy serves them as a REST API via API Gateway and Lambda.

In Phase 1 the agent sets up the monorepo, `tests.json` and the shared Zod schemas. The endpoint's request and response types, like all others, are Zod schemas in the generated `shared/` package.

Phase 2a produces the CDK stack and stub Lambda handlers. Committing and pushing them triggers `deploy-infrastructure.yml`, and the agent then polls the AWS SSM parameter `deploy-state` until `status=succeeded`. Full handlers arrive in Phase 2b, after the agent reads `ApiUrl` from deploy-state.

Phase 3 creates `frontend/.env` with `VITE_API_URL` and builds the full frontend. The agent has a starting point in the scaffold template, `frontend-scaffold-template/`, a pre-configured React+Vite project that it copies.

Phase 4 covers writing and verifying tests, with Playwright for the frontend and `backend-verify.cjs` for the backend. For a backend test, the script writes `screenshots/test-id-console.txt` and `screenshots/test-id-result.txt`. The result file must contain `VERIFIED_BY: backend-verify.cjs` and `RESULT: PASS`, and the agent must `Read` both files before marking the test as passing.